A ferry-scheduling service's lead developer has spent the afternoon rewriting `CLAUDE.md` and has not committed yet. She would like one number for her commit message: how much bigger or smaller the file has become for Claude.

Git supplies the committed version, the disk supplies the working copy, and the Claude API's `count_tokens` endpoint measures each in tokens. The endpoint is stateless, so each version needs its own call. Using the Anthropic Python SDK:

```python
from anthropic import Anthropic
import subprocess

client = Anthropic()
def count(text: str) -> int:
    return client.messages.count_tokens(
        model="claude-opus-5-6",
        messages=[{"role": "user", "content": text}],
    ).input_tokens

before = subprocess.check_output(["git", "show", "HEAD:CLAUDE.md"], text=True)
after = open("CLAUDE.md").read()
print(count(after) - count(before))
```

Subtracting the before count from the after count gives a positive number when the edit added tokens. The figure is specific to `claude-opus-5-6`, so change the ID if inference runs on another model.